**Why does Escape get me out of some Claude artifacts but not others?**

*I've used artifacts for a long time, and the key seems inconsistent between them.*

Two cases behave differently from a new artifact opened in a conversation. The first is a legacy artifact, which you can recognize by the controls at the top of the panel to view the code, copy the content, or download it. Legacy artifacts don't have the Escape route out of the artifact's content. The second is an artifact opened on its own page from the Artifacts tab, which has no panel to close. With a new artifact opened from a conversation, Escape steps outward until focus reaches the panel beside the chat, and another press closes that panel.